**Q: The response shows `"tags": {}` for a chat. So it's safe to record that chat as untagged?**

Not always. In the Get chat messages response of Anthropic's Compliance API (`GET /v1/compliance/apps/chats/{claude_chat_id}/messages`), `tags` maps the text of each tag key to the text of its value. It covers only tags set on the chat itself, and a project's tags aren't included. The map is empty in four cases:

- The chat has no tags.
- The chat's `deleted_at` timestamp is set.
- The chat is currently in a project.
- The chat's tags aren't served.

Only the first case means untagged. The same response carries `deleted_at` and `project_id`, which help you recognize the deleted and project cases.